Marco's CLI writes a correct `<claude-code-hint />` tag, the stderr line that asks Claude Code to offer a plugin for installation. One colleague saw the prompt; Marco himself never has, even in an interactive terminal session. He installed the plugin on his own laptop weeks ago while building it.

That explains his case. Claude Code checks the tag's `value` attribute, which holds the plugin in `name@marketplace` form, against three conditions. The plugin must be found in Claude Code's local copy of an official marketplace. It must not be installed already. And no policy may block it.

If any one of these fails, no prompt appears. Marco's installed copy rules him out, and a teammate whose Claude Code policy blocks the plugin would see nothing either.